**Anthropic C# SDK 13.16.0**

Version 13.16.0 of the Anthropic C# SDK was released on 2026-12-01 with two API features. The first was support for Claude Managed Agents on Amazon Bedrock. The second was a new error code, `storage_not_ready`. For C# developers, this is the version in which Bedrock support for Claude Managed Agents first appeared.